**Structured outputs is listed as "Yes (qualified)" for ZDR. Is that a real yes? Can we use it under our Legacy ZDR agreement?**

Yes, you can. Claude API features marked "Yes (qualified)" are usable under a Legacy zero data retention (ZDR) arrangement. The qualifier signals that the feature keeps a minimal, documented set of technical data, while your prompts and Claude's outputs aren't stored. With structured outputs, only the JSON schema is cached, for up to 24 hours since its last use. Cache diagnostics (`/v1/messages` with `diagnostics`) carries the same label: it briefly retains a fingerprint of cryptographic hashes and token-count estimates for comparison against the next request.